**Worked example: a meeting prep widget built by Claude**

When Anthropic announced Claude's custom Home Screen widgets on December 14, 2026, its first example was a meeting prep widget. The example illustrates how a request becomes a widget and where the widget's information can come from.

**The prompt.** Anthropic used this request: "Make me a Home Screen widget with my next meeting, what I need to know for it, and a button to join."

**The result.** The widget Anthropic showed displayed a meeting called Budget review in 24:56, a Join button, two notes, and the location Cedar + video. Someone reusing the prompt may get a widget that looks different, as Anthropic noted.

**Where the details come from.** Claude can pull in details from an app that the user connects. Each widget can use one app the user has connected to Claude, or websites the user approves. Some widgets need access to apps or other information, and for that reason Claude usually asks for permission first.

**Claude's part inside the widget.** The prompt asks for "what I need to know" for the meeting. Widgets can use Claude themselves, and the case Anthropic gave for this was pulling out what a user needs to know for a meeting.

**Finishing.** To change something, the user asks Claude. When the widget looks right, the user adds it to the Home Screen.